**Q: I'm fairly new to single-cell work, and my scVI integration just crashed with a memory error. What should I try?**

Reduce the batch size and use a GPU. Those are the two suggestions in the scVI/scANVI troubleshooting table of the scvi-tools skill in Anthropic's bio-research plugin, which attributes memory errors to having too many cells. The batch size is the `batch_size` argument of `model.train`. The skill's standard scVI workflow, shown below, sets it to 128, so that is the value you would lower if you started from this call.

```python
model.train(
    max_epochs=200,
    early_stopping=True,
    early_stopping_patience=10,
    batch_size=128
)
```